For Claude to treat Close CRM as a trusted system of record, it needs a way to reach Close data directly and interact with it. The Claude marketplace listing for Close says this connection is made over the Model Context Protocol (MCP), through an interface that the listing calls secure and standardized. The component that provides this interface is the Close MCP server.